**Direct connections that `allowedEgressHosts` does not restrict**

A host list in `allowedEgressHosts` filters what a task's sandboxed commands can reach in Claude Desktop on 3P, but one kind of sandbox traffic falls outside it. That traffic also skips every proxy, including a pinned one and the OS setting, and goes straight to the network. It consists of the update checks that the sandbox virtual machine performs for itself.